**A code review bot that attaches files and swaps repository tokens**

A code review bot runs a maintenance script inside its `limited` cloud sandbox. The script attaches a fresh diff file to the session and replaces an aging repository token, both through the Claude API.

Both steps are restricted in Claude Managed Agents (beta, header `managed-agents-2026-04-01`). From a `limited` cloud sandbox, a call that adds a file to a session or rotates a repository's token fails with a key from any organization. So does a call that redeems a fallback credit, which some Messages API requests do.

The status is 400 when the key belongs to the session's organization. With another organization's key, the call can return 400 or 403.

The errors arrive in stages from December 14, 2026, so the bot's developer moves these calls out of the sandbox without waiting for a failure.